Two teams at a parking-permit software company disagree about who proves the product's identity to Anthropic. The application team plans to sign a token in its own code, while the infrastructure team expects its signing service to call Anthropic directly.

Claude Platform OAuth splits the work. The proof is a client assertion, a short-lived JWT. Your identity provider, a service in your own infrastructure, issues and signs it; the app does not. Your back end then sends it to authenticate the OAuth app, in the body of each `POST` to the PAR (pushed authorization request), token, and revocation endpoints:

```json
{
  "client_id": "<your client ID>",
  "client_assertion_type": "urn:ietf:params:oauth:client-assertion-type:jwt-bearer",
  "client_assertion": "<JWT from your identity provider>"
}
```

The body also carries the endpoint's other parameters. A confidential client can send `client_secret` in place of the two assertion parameters. The service is in beta, can change, and might not suit production use.